So that an advisor or reviewer can check a value against the system that gave it, an estate brief preserves provenance. Citations stay next to their values or in numbered notes beneath the table, retaining system name, citation id and page, with only the document's name open to shortening. Links appear in full beside the system's name: in an Actual titling / beneficiary cell, on the opening line of the content a read supplied, or in a "Nothing found" sentence or "— pending [system]" marker, and never as a standalone list. The estate-and-tax-brief skill of Anthropic's Claude for Financial Advisors plugin sets these rules.